More than 15 internal use cases and a fivefold growth in AI initiatives were reached within one year by a European digital bank that began using Claude in 2024. Anthropic's customer story reports these figures for N26, a fully licensed bank active in 24 European markets, which built Claude into applications across its customer service work.